**How Zoom Meeting SDK for Web error codes are organized**

The Zoom plugin, found at `partner-built/zoom-plugin` in Anthropic's knowledge-work-plugins GitHub repository, is a Claude plugin for planning, building and debugging Zoom integrations. Its meeting-sdk skill contains an error-code reference for the Zoom Meeting SDK for Web, and that reference sorts codes into numeric ranges. Codes 0-2 are general or success results, 3000-3999 cover meeting validation, and 4000-4999 report connection status. Above those sit system and service codes at 6000+, SDK version codes at 10000+ and Simulive codes at 13000+.

Only three codes occupy the lowest range. `0` SUCCESS means that a function was invoked successfully. `1` FAIL is a general function error, for which the reference advises checking parameters and SDK state. `2` MEETING_NOT_INIT appears when the meeting is not initialized, and the remedy is to call `init()` before `join()`.

The connection range mixes two kinds of problem. Some codes concern the link or the request: `4000` RE_CONNECTING asks the app to wait for reconnection, `4001` DISCONNECT calls for checking the network and trying to rejoin, `4003` INVALID_PARAMETER points to the required join fields, `4008` PARTICIPANT_EXIST says the user is already a participant, and `4009` SERVER_ERROR is an internal server error that should be retried.

Other codes in the range describe the state of the meeting or a policy on it. After `4004` MEETING_ENDED, no join is possible because the meeting is over. `4005` MEETING_CAPACITY_REACHED means the meeting is full and the host needs to increase capacity, while `4006` MEETING_LOCKED lasts until the host unlocks the meeting. `4007` REJECT_BARRIERS is an information barriers rejection, and the reference directs the user to the admin about policies.